**Reference: Aleph tool names, grouped by object**

Aleph, a Claude Marketplace plugin that links Claude to live finance data, lists its tools by name. The groups below sort those names by the action or object that each one mentions.

**Templates, ranges, blocks and versions**
- `apply_template`
- `clear_spreadsheet_range`
- `copy_or_move_block`
- `compare_spreadsheet_versions`
- `compare_table_versions`

The last two are version-comparison tools, one named for spreadsheets and one for tables.

**Dashboard deletion**
- `delete_dashboard`
- `delete_dashboard_custom_data_connect`
- `delete_dashboard_page`
- `delete_dashboard_section`
- `delete_dashboard_theme`

All five share the prefix `delete_dashboard`, and four of them add a narrower object after it.

**Dimensions, mappings, calculated items, exchange rates and checks**
- `delete_dimension` and `delete_dimension_value`
- `delete_mapping` and `delete_mapping_rules`
- `delete_calculated_item`
- `delete_exchange_rate`
- `delete_check`

Two pairs appear here: a dimension and a dimension value each have a deletion tool, and so do a mapping and mapping rules.

**Automations, blocks, skills, folders, spreadsheets and connectors**
- `delete_automation`
- `delete_block`
- `delete_custom_skill`
- `delete_folder`
- `delete_spreadsheet`
- `delete_mcp_connector` and `delete_allowed_mcp_connector`

In the final pair, MCP stands for Model Context Protocol.

Some objects turn up in more than one group. Blocks are named in both `copy_or_move_block` and `delete_block`. Spreadsheets are named in three tools, namely `clear_spreadsheet_range`, `compare_spreadsheet_versions` and `delete_spreadsheet`.